**If I add CLAUDE.md files to `frontend/` and `api/`, Claude Code will load them all at startup, right? I'd rather not fill the context with rules for modules I'm not touching.**

They aren't loaded at startup. At session start, Claude Code reads the `CLAUDE.md` instruction files at and above your working directory. A subdirectory file, `<subdir>/CLAUDE.md`, is loaded on demand later, when Claude reads files in that directory.

That behavior suits module-specific rules. If `frontend/` and `api/` follow different conventions, give each folder its own `CLAUDE.md`. In a session started at the repository root, the `api/` rules enter the context once Claude reads files in `api/`.